**Would rewriting our Python worker in Go make unresponsive MCP calls fail any sooner? The wait is painful.**

No, the two SDKs behave alike here. For a Claude Managed Agents (beta) self-hosted worker with no timeout on its MCP client, Python and Go use one and the same backstop for a hung call to a wrapped MCP server: the worker's tool call limit. It fires after 325 seconds in either language, and only then does the call turn into an error tool result. TypeScript is the SDK that differs, because its backstop is the MCP SDK's default request timeout of about a minute. The long wait comes from the missing MCP client timeout, and moving from Python to Go leaves that condition in place.